Marta, in-house counsel at a manufacturer of industrial sensors, has a mixed list for the month. A competitor's product looks close to one of her company's patents, an inventor needs a new application written, and a licensing colleague wants to know how certain claims line up with a technical standard.

Each item corresponds to something the Solve Intelligence plugin offers in Claude. Its Claude marketplace listing says users can ask Claude to find prior art or infringing products, conduct legal research, map claims to standards, and analyse or draft patent documents. Prior art is the earlier work relevant to an invention, and claims are the statements in a patent that define what it covers. With the plugin added, Marta can ask Claude to look for infringing products, to draft the inventor's patent document, and to map the claims to the standard for her colleague.